The meta-framework (Skill 9) of the scientific-problem-selection skill in Anthropic's Bio-Research plugin separates two modes of use. Its complete workflow, which runs Skills 1-8, is recommended for a new project from scratch, a major pivot or reframe, a grant or fellowship application requiring systematic planning, thesis committee meeting preparation, startup company planning, or any wish for a comprehensive, documented process. Individual skills suit a user at a specific stage (for example, needing only risk assessment), a quick consultation on one aspect, an update to one component of an existing plan, or teaching or learning one concept.